Does the model ID change when a verified organization takes Claude Mythos 5 from the Claude API to a cloud platform? On three of the four cloud offerings it stays the same: Microsoft Foundry, Claude Models on Google Cloud (Google managed) and Claude Models on Google Cloud (Anthropic managed) all accept `claude-mythos-5`, just as the Claude API does. The fourth offering adds a prefix. That platform is Amazon Bedrock, where the ID reads `anthropic.claude-mythos-5`.